A planetarium's kiosk must never wait more than 20 seconds on a single request to its show-scripting agent, which runs on Claude Managed Agents. The developer polls session events from Python over raw HTTP and searches for an "overall time limit" option.

Neither `requests` nor `httpx` has a built-in total wall-clock timeout; their read timeouts reset with each byte. A hard deadline belongs at the loop level: measure elapsed time with `time.monotonic()`, and break or cancel a request that exceeds its time budget. A watchdog thread can do the cancelling, or `asyncio.wait_for()` around async httpx:

```python
# http: a configured async httpx client
deadline = time.monotonic() + 300
while time.monotonic() < deadline:
    try:
        resp = await asyncio.wait_for(
            http.get(f"/v1/sessions/{session_id}/events"), 20
        )
    except asyncio.TimeoutError:
        break
    await asyncio.sleep(5)
```

The SDK's `client.beta.sessions.events.list()` remains the preferred option, since it handles timeout and retry sanely.